A birdwatching app asks Claude to name a species from a written description. Its test script records the word `"pass"` or `"fail"` for each answer, which reads well in a terminal but produces a report with no scores in it.

The eval report built by the claude-api skill reads scores in one form only. The runner, the script that executes the app on each input, must write every result's `grade` as a dict shaped `{metric_id: number}`:

```json
"grade": {"species_match": 1}
```

A string such as `"pass"` or a bare number doesn't qualify. In the full viewer from `build-report.mjs`, the wrong form appears as dashes in the Eval table's metric columns. In the lite report from `build-report-lite.mjs`, it appears as a blank per-variant column. The developer changes the runner to emit a metric id with a numeric score, then rebuilds the report.